The app ID `07c030f6-5743-41b7-ba00-0a6e85f37c17` belongs to M365 MCP Server for Claude, and `08ad6f98-a4f8-4635-bb8d-f1a3044760f0` belongs to M365 MCP Client for Claude. These are the pair of apps that the Microsoft 365 connector for Claude relies on in a Microsoft tenant (an organization in Microsoft Entra). When the Global Administrator has no Claude account, handling just one of them isn't enough, since each must be added and then approved.